**Q: I'm new to running Claude Desktop on 3P, and our gateway logs show a `400` from the provider that says `bound to a different conversation`. Nobody switched conversations. What does it mean?**

It means that the content before a thinking block has changed. On models with preserved thinking, the provider ties each thinking block to the `system`, `tools`, and `messages` content that preceded it, and the session sends those blocks back in later requests. When the earlier content no longer matches, the provider can answer with that `400`.

The change can happen in your LLM gateway or after a Claude Desktop update, for example. If the gateway forwards the status code and error body unchanged, the session removes the earlier thinking blocks and retries, and the user sees only the reply.